**SEP-2149: forming an MCP Interest Group**

SEP-2149 (Final, created 2025-01-15) describes how a Model Context Protocol (MCP) Interest Group (IG), a group for discussion and knowledge-sharing, comes into being. The proposer fills out the creation template in the `#wg-ig-group-creation` channel on the MCP Discord. A Core Maintainer then reviews the proposal. The IG and its Facilitator or Facilitators, who lead it, must be sponsored by at least two Core Maintainers or by one Lead Maintainer. After sponsorship, the Facilitators organize the IG and create a charter. The SEP preserves the process as accepted.